**Q: I remember being able to put the author of a Claude Code plugin on one line instead of writing a nested object. Is that allowed in `plugin.json`?**

It is. The manifest reference in Anthropic's plugin-dev plugin gives a string-only alternative for the `author` field, with the email in angle brackets and the URL in parentheses:

```json
{
  "author": "Jane Developer <jane@example.com> (https://janedeveloper.com)"
}
```

The main form is an object in which `name` is required, while `email` and `url` are optional:

```json
{
  "author": {
    "name": "Jane Developer",
    "email": "jane@example.com",
    "url": "https://janedeveloper.com"
  }
}
```

The listed uses of the field are credit and attribution, a contact for support or questions, marketplace display, and community recognition.